Per-user cost in US dollars over a range of dates can be retrieved from the Claude API through an operation that the reference describes as "[Legacy] Get per-user cost in USD across a date range." The [Legacy] tag is part of that official description. This operation, named "Get Per-User Cost", belongs to the User Cost Report page among the beta organization analytics endpoints, and it is called with the HTTP method GET on the path `/v1/organizations/analytics/user_cost_report`.